**Q: We use Vercel's Chat SDK and might want Teams later. Is there a Claude Managed Agents example that won't tie us to the browser?**

Look at `chat-sdk/` in the `managed-agents/` folder of Anthropic's claude-quickstarts repository. It puts a research analyst in a browser chat, and the same handler moves to Slack, Teams, Discord, Telegram, or WhatsApp by swapping the adapter.

Each conversation is one persistent Managed Agents session, and the conversation ID is the session ID. The analyst researches with web search, then streams its final brief token by token using session `event_deltas` previews, while a live feed shows the tool calls. The quickstart needs no third-party credentials.